**Q: Debugging a streamed reply from the Claude API with server-side fallback in play. Any way to know which model produced the answer?**

Yes. An application that streams a response with server-side fallback can find the model that answered. This matters because server-side fallback allows another model to take over during the response, so the model named in your request may not be the one that finished the job. When you investigate a particular reply, look up the answering model and do not assume it from the request. The application can also mark the point in the stream where the takeover occurred. Claude Platform's example "Streaming a response with server-side fallback" shows both tasks.